**Forum answer: "`ant` ignores my `ANTHROPIC_WORKSPACE_ID`"**

*Question.* "I authenticate the `ant` CLI with Workload Identity Federation (WIF) environment variables and no profile. I exported `ANTHROPIC_WORKSPACE_ID`, but it has no effect. Should I set it to `default` instead?"

*Answer.* The value is not the problem. Without a profile, `ant` does not pass that variable into the token exchange. Put the workspace in a federation profile, which is a named configuration file, and select it with `ANTHROPIC_PROFILE`. Save this as `<config_dir>/configs/reports.json`:

```json
{
  "version": "1.0",
  "authentication": {
    "type": "oidc_federation",
    "federation_rule_id": "fdrl_...",
    "identity_token": {
      "source": "file",
      "path": "/var/run/secrets/anthropic.com/token"
    }
  },
  "organization_id": "<UUID>",
  "workspace_id": "wrkspc_..."
}
```

```bash
export ANTHROPIC_PROFILE=reports
```

Once this profile is loaded, its explicit `workspace_id` wins over `ANTHROPIC_WORKSPACE_ID`. Environment variables fill only the fields that a profile leaves out.

On `default`: the literal is accepted as a name for the organization's Default Workspace, both in the request's `workspace_id` field and in `ANTHROPIC_WORKSPACE_ID`, but it is deprecated in both places. Use that workspace's `wrkspc_...` ID instead.

You may not need a workspace value at all. If the request omits `workspace_id`, the server picks the rule's sole enabled workspace. That works only for a rule with one workspace; a rule enabled for all workspaces or for several requires the ID.

*Follow-up.* "Can I reuse the token that I already have after I change workspaces?"

*Answer.* No. The exchange scopes each minted token to the workspace chosen at that moment, so acting in a different workspace takes a new exchange.